**Q: I assumed that if the finalize judge in a short siege ending keeps saying the claim isn't proved, the run loops until it is. Is that how math-proof works?**

No, the retry happens at most once. In the siege skill's SHORT proof tail, a first finalize reply beginning "MAIN CLAIM: NOT PROVED" means the certified chain did not survive the verify query. The session notes "tail: short, then full" in state.md and renames the verify files in the run directory: r3_verify.md becomes r3_verify.first.md, and any answer or partial file becomes r3_verify.first.answer.md or r3_verify.first.partial.md. Select, commit wave and finalize then run once more as in the FULL tail. That second pass carries finalize to the end whatever its reply's first line says.